**The `image` block of a deployment's user message**

`image` is a block attribute under `initial_events.user_message.content` in the `anthropic_beta_deployment` data source of the Anthropic Terraform provider. Its only attribute is `source`, the source of the image data, which is read-only and has three attributes of its own: `base64`, `file` and `url`. Unlike a document source, an image source has no `text` attribute.

```text
initial_events.user_message.content.image.source.base64
initial_events.user_message.content.image.source.file
initial_events.user_message.content.image.source.url
```